Read endpoints of the Claude Compliance API accept an area-specific scope, such as `read:compliance_activities`, `read:compliance_org_data` or `read:compliance_user_data`. Their 403 scope errors also show one more entry under `Needed one of:`, the list of scopes of which any one grants access. The entry recurs because a single read-only audit scope is accepted by all Compliance API read endpoints, and that scope is `read:org_audit`.